Ten thousand is the most tool definitions that one Claude API request can hold back for on-demand discovery. A team aggregating 12,000 tools would need to cut the set sent in any one request, since it exceeds the ceiling by 2,000. The tools counted against this maximum are the ones marked `defer_loading: true`, which Claude reaches by searching with the tool search tool instead of having them loaded up front.